An intern named Tomás was asked to script a lookup of one of his organization's Claude Workspaces. His first draft put the ID into a JSON body, the way he had done for other services, and he wasn't sure where the value belonged.

In the Claude API's Get Workspace endpoint, the identifier goes in the URL. The route is `GET /v1/organizations/workspaces/{workspace_id}`, and it has one path parameter: `workspace_id`, a string that holds the ID of the Workspace. Tomás drops the body and places the ID at the end of the path. With an ID such as `wrkspc_01AbCdEfGhJkLmNpQrStUvWx`, the request becomes:

```bash
curl https://api.anthropic.com/v1/organizations/workspaces/wrkspc_01AbCdEfGhJkLmNpQrStUvWx \
    -H 'anthropic-version: 2026-10-21' \
    -H "Authorization: Bearer $ANTHROPIC_API_KEY"
```

The ID is the only thing that changes from one Workspace lookup to the next.